**Q: After we disconnect a workspace from Claude Tag, does Claude keep answering for a grace period? And do charges continue?**

Neither, as far as channels go. Once you disconnect a Slack workspace from Claude Tag, Claude stops replying in that workspace's channels right away, with no wind-down. Your Claude organization also stops being billed for Claude usage in that workspace.

Direct messages behave differently. One-to-one conversations from members who connected a Claude account run on each member's own account, so they continue until the deletion that follows a disconnect removes the member's account link. Keep in mind that disconnecting also deletes the workspace's Claude data permanently, so time it for when your team is ready.